"Automatically approve" in Claude in Chrome offers the speed of uninterrupted work along with a layer of protection that "Skip all approvals" doesn't have: every action is reviewed before it happens. Anthropic tested this safety check extensively before release, including with outside security experts who tried to sneak dangerous actions past it. No defense is perfect. For work with real consequences, such as money, messages sent as the user, or important files, users should stay close and review what Claude does or consider switching to "Manually approve."